**Our planning ticket just says "add structured outputs" for the Claude integration. Before I estimate it, what does that term cover?**

Ask which half the ticket means, because on Claude Platform the term spans two features. Both exist so that code can parse what Claude produces.

JSON outputs, configured through `output_config.format`, set the format of Claude's response. Pick these when your program reads the answer itself.

Strict tool use, switched on with `strict: true` on a tool, guarantees schema validation on tool names and tool inputs. Pick this when invalid tool inputs are what breaks your application.

You aren't forced to choose: a request can use either feature independently or both together.